A drone-mapping startup has two deployments linking Claude to its flight-log servers, one from an early trial and one built later. Both now log `is below minimum supported version`, and the developer plans the same upgrade for each.

They may need different treatment. For MCP tunnels in Claude Enterprise, a research preview tunnel has a page in claude.ai that shows a **Beta** badge or **Beta token**, or lacks a **Connect tokens** section. If such a tunnel runs a release before 3.0.0, this tunnel client message is resolved by following **Upgrading from research preview**. For any other tunnel, upgrade to the latest release.

The early deployment could also log `invalid credential`. On a research preview tunnel for chart 2 or earlier, marked "This is a beta tunnel", that message leads to the same upgrade from research preview.